**Two spellings of the same skill version**

A law-office drafting tool uses one coordinator agent that hands work to several subagents, and all of them share a formatting skill. The coordinator asks for the skill's `latest` version, while the subagents name the newest version by its number. On self-hosted Claude Managed Agents 0.17.0 this worked. After the upgrade to 0.20.0, sessions refuse to start.

Releases that follow 0.17.0 require a coordinator and its subagents to write a given skill's version the same way. The way it is written matters, so `latest` counts as a mismatch with the newest number even when both would mean the same version.

The developer picks a single value, either `latest` or the number, and uses it in every agent involved. Updating the subagents is only half of the job: the coordinator must then be pointed at those updated subagents.